The matter-workspace component of the Commercial Legal plugin for Claude manages matter workspaces. Its actions are new, list, switch, close and detach, the last of which is marked as practice-level. It is intended for multi-client practitioners, for example when they need to create a matter, switch the active matter, list matters or archive a matter.